**Teaching Claude a workflow that repeats**

When someone wants Claude to carry out the same workflow again and again, shaped to their own way of working, Anthropic's mechanism for this is called a skill. In Anthropic's words, skills are "a way to teach Claude repeatable workflows tailored to how you work." The feature first appeared in October, ahead of the December 18, 2025 announcement that extended skills to organizations and partners.